To read the default enabled flag and the default permission policy of the agent toolset for a Managed Agents agent on Amazon Bedrock, a Terraform user turns to the public-beta Anthropic Terraform provider. Its `anthropic_beta_bedrock_agent` data source reports the policy for tool execution as `permission_policy` and the flag as the Boolean `enabled`. Neither value can be set through the data source, since both are read-only. These two attributes make up the nested schema `tools.agent_toolset_20260401.default_config`.

```text
tools.agent_toolset_20260401.default_config.enabled
tools.agent_toolset_20260401.default_config.permission_policy
```